A one-week challenge to schedule a first task, together with ready-made prompts, is what Anthropic says attendees take home from its live session on having Claude run recurring work on a schedule. Anthropic also says that they leave knowing how to write that first task. The session in question is the "Scheduled tasks" webinar, held with partner Andela and dated Dec 22, 2026.